A user who wants to run live iOS and Android cloud devices from Claude, and also look through their team's shared record of app behavior, can find a plugin for both tasks in the Claude marketplace on claude.com. That shared record is called Revyl Atlas, and the plugin that opens it and operates the cloud devices is named Revyl.